Checking the status or health of a WordPress site, managing its users or comments, updating its settings and checking its plugins are all site administration requests. Within the Wordpress MCP plugin on the Claude marketplace, one component is listed for requests like these, and it carries them out through the MCP Adapter. The marketplace names that administration component `wp-admin`.